**How do I find out who changed our IP allowlist in a Claude Console organization?**

You need the Compliance API. If you set it up, its Activity Feed records every range that a request adds to or removes from the list through the Claude Admin API's IP allowlist endpoints (beta, header `admin-ip-allowlist-2026-10-22`). A Claude Console organization without the Compliance API has no record of who made a change.

The monitor itself has a weak spot. A write to the list can remove the range of the system that reads the Activity Feed, which blocks that system from the feed. Set an alert that fires when the feed reader receives a 403 response.